**Pre-launch checklist for an application that gives Claude tools**

Go through these items before shipping a Messages API integration. Client tools are those that execute in your application, and server tools are those that execute on Anthropic's infrastructure.

- [ ] **Execution code exists for `bash` and `text_editor`, if you offer them.** Anthropic defines their schemas, yet they remain client tools. Your code performs the operation and returns a `tool_result`.

- [ ] **The handler recognizes `stop_reason: "tool_use"`.** This value means that Claude is asking your application to run client tools. The response then includes one or more `tool_use` blocks.

- [ ] **Each `tool_use` block is read in full.** Take the tool from `name`, the arguments from `input`, and keep the `id` for the reply.

- [ ] **Results are addressed correctly.** A `tool_result` block sits in a message whose role is `user`, and its `tool_use_id` matches the `id` of the call. In Python, where `tool_use` is the block being answered:

```python
{
    "role": "user",
    "content": [
        {
            "type": "tool_result",
            "tool_use_id": tool_use.id,
            "content": "15 degrees Celsius, partly cloudy",
        }
    ],
}
```

- [ ] **You have made a decision about parallel tool use.** One response can call several tools at once. Either process every block, or request at most one call per turn with `tool_choice={"type": "auto", "disable_parallel_tool_use": True}`.

- [ ] **Mixed groups of calls are accounted for.** A server tool normally hands you its results with no execution handling on your side. The exception arises when Claude calls the server tool in the same group of parallel tool calls as one of your client tools. Applications that list both kinds of tool should not assume that the simple server tool behavior always applies.